The style guide of the Clinical Trial Forecast skill (Anthropic's anthropics/life-sciences repository) names one topic as the "centre of gravity" of the report: the derivation of the forecast trial's effect from the earlier data. That holds for all three main parts, which are the Summary, the narrative and the appendix. For this derivation, Claude is told to lay out in full the evidence, the alternatives considered and the sensitivity of the estimate to each step.